**If I skip the file policy, can Claude upload any file on the machine?**

*I've seen libraries where "no rule" means "allow all", so I want to be sure.*

The default runs the other way. When the beta browser toolset in the Python or TypeScript SDK gets no `file_policy` (TypeScript: `filePolicy`), the SDK refuses every upload that gives a path or a document ID.

Uploads open up only as far as the policy allows. With the shipped class (`BetaLocalFilePolicy` in Python, `BetaNodeFilePolicy` in TypeScript), the SDK resolves each upload path, following symlinks, and refuses any path that ends up outside the upload roots, the directories you list as allowed. A link inside `/task/uploads` that points outside the roots is therefore refused. These checks protect only a browser that shares the SDK process's filesystem.